A museum's audio-guide scriptwriter calls Claude on Amazon Bedrock, and curators are tired of resubmitting by hand when a passage about an exhibit gets declined. The developer is also choosing which model to standardize on.

Client-side fallback removes the manual step. It is SDK middleware, set once on the client, that sends a refused request to the next model in a list until one answers or the list ends. On Amazon Bedrock it is in beta on the Messages API for eight models: Claude Haiku 5.5, Claude Sonnet 5.5, Claude Opus 5.5, Claude Opus 5, Claude Fable 5.1, Claude Fable 5, Claude Mythos 5.1, and Claude Mythos 5.

Claude Fable 5.2, Mythos 5.2, Opus 5.6, and Sonnet 5.6 aren't on that list. Amazon Bedrock (bedrock-runtime) has a different list, so check which of the two the app uses.